**Questions and answers on the Smarter Drafter plugin**

*What is Smarter Drafter, and where is it listed?*
Smarter Drafter appears among the plugins in the Claude marketplace. Its one-line description reads: "Draft client-ready legal documents from your firm's approved templates, inside Claude." The connection that links Claude to the firm's document automation engine is named the Smarter Drafter MCP.

*Whose templates does it use?*
The templates are the ones that the user's own firm has approved.

*Where does the wording of a finished document come from?*
According to the Smarter Drafter listing, all of it comes from the firm's approved precedents, down to every word in the output.

*What does the listing say about invented content?*
It claims that the output contains no hallucinated clauses and no fabricated citations. This is the listing's own statement about the plugin, made alongside its claim that approved precedents supply every word.

*How many tools does the Smarter Drafter MCP provide?*
It provides six. Two of the names refer to forms: `search_forms` and `get_fields_by_form`. The other four refer to submissions: `create_submission`, `update_submission_answer`, `submit_submission` and `get_submission_generated_documents_url`.